**Q: We finished most of Claude Academy's course on human-agent teams. Should we spend a quarter planning a company-wide rollout before we add an AI agent to anything?**

A long planning phase runs against what that course recommends. Claude Academy's "Building effective human-agent teams" course closes with a getting-started checklist that covers only a team's first two weeks, and its guiding advice is "Start soon, but start small." A human-agent team is a group of people and AI agents working together in a shared space. The checklist begins with one collaboration space, three to five people and one agent, then adds steps such as writing a roster of recurring jobs, giving the agent a single visible job and holding a weekly retro.